Reaching Claude by way of a cloud platform's endpoint means signing in with that platform's credentials. Claude Models on Google Cloud (Anthropic managed) illustrates the rule, since Google Cloud credentials are what it uses. A workload that sends its requests to the Claude API itself is in a different position: it can exchange a token from its own identity provider for a short-lived Anthropic access token. That direct-call case is the one Workload Identity Federation setup covers.